**Small fix or larger plan: how Claude routes a ticket**

The size of a request decides what Claude produces after triaging it. For a small fix with clear bounds, Claude delivers a PR that passes through the review gate. For bigger work, it writes an intent.md file that enters Stage 1 (Plan) of the AI-native SDLC playbook. The request need not be an incident, and it can come from a tag on a ticket over MCP or from a question in the channel. This routing is part of Claude Tag, a public beta currently available in Slack.